**Q: If AI makes features so cheap to build, what's the harm in adding a few more to my MVP?**

Anthropic's Founder's Playbook, its guide for AI-native startups, calls this trap "zero-friction scope creep." Scope creep has always been a startup risk, but the real cost of engineering time traditionally held it in check. According to the guide, that forcing function no longer exists in the same way when adding a feature takes an afternoon instead of a sprint. Each addition looks defensible by itself, whether it's handling an edge case or supporting a workflow users will want. With agentic coding each one takes so little effort that it doesn't feel like scope creep in the moment. As the product sprawls beyond its original boundaries, though, you risk losing direction and momentum.